**Q: I've done SEO for years. My assumption is that Ploy, the marketing plugin for Claude, only deals with traditional search engines. Correct?**

That assumption is too narrow. Ploy's Claude marketplace listing says the platform can "improve your website's visibility in search engines and AI answers," which names two places where a site can show up. Search engines are one of them, and AI answers are the other. The claim comes from the listing, which presents it alongside Ploy's other capabilities, such as building brand-matched pages and creating personalized landing pages. Growing traffic is one of the purposes the listing gives for using Ploy in Claude.